An on-call engineer at an online education company sees a request involving the company's bucket fail with a complaint about capacity. Her first guess is that the bucket is full, but her cloud console shows nothing wrong.

The shortage is on Anthropic's side. In the Claude API's beta External Storage feature, which registers buckets from an organization's own cloud account, `storage_capacity_reached` (HTTP 400) means Anthropic has no room for this External Storage at the moment. The remedy is to contact your Anthropic account team.

The details object is `BetaStorageCapacityReachedErrorDetails`, with two members:

```
error_code: "storage_capacity_reached"
field: string
```

`field` names the request field at fault, so she can see which part of her request the refusal concerns and mention it when she contacts the account team.